**Managed `effortLevel` isn't sticking in Claude Code. How do I enforce a ceiling?**

Use `maxEffortLevel`. The managed `effortLevel` key is just a default, and a developer has three ways to change it: the `--effort` flag, the `/effort` command, and the `CLAUDE_CODE_EFFORT_LEVEL` environment variable.

The `maxEffortLevel` key caps the level. With Claude Code v2.1.267 or later, the lowest cap found in any admin source applies, and no source can raise it. A developer who sets a lower cap in their own settings or with `--settings` gets that lower cap. Keep `effortLevel` for the default you want and add `maxEffortLevel` for the limit.